Suppose a test suite mocks Claude API calls with `respx` or `pytest_httpx`, and after a Python SDK upgrade the mocks no longer intercept anything. The explanation is a change of HTTP library. Those tools patch `httpx`, but version 1.x of the `anthropic` SDK doesn't use `httpx` as its HTTP layer anymore, so its traffic passes by them unnoticed. The SDK now relies on the maintained fork of that library, named `httpx2`.